Routing a customer's Claude traffic so that its safety data lands in that customer's bucket takes a dedicated workspace. The platform that serves the customer links the workspace to them and to nobody else, and the bucket and any key are attached to it. Review of the customer's Safety Cases, records in the bucket that their team can read, falls to that team. This is how a customer's own bucket works in Enterprise Frontier Safeguards (EFS).